While building a homework-planner agent, a developer runs a throwaway tool server on `127.0.0.1` and also wants the office's test servers on private addresses to keep answering.

MCP tunnels on Claude Platform (research preview) handle this through the proxy's allowlist, which decides which upstream MCP server addresses the proxy may dial. It is a YAML list of CIDRs (address ranges) under `upstream.allowed_ips` in `config/mcp-proxy.yaml`:

```yaml
upstream:
  allowed_ips:
    - 10.0.0.0/8
    - 172.16.0.0/12
    - 192.168.0.0/16
    - 127.0.0.0/8       # loopback, for local testing only
```

The top three entries are the RFC1918 private ranges. They are the default, but they are repeated here because a configured list replaces the default. The last entry is loopback, which the default does not include and which covers `127.0.0.1`. It is meant for local testing only, so it comes out of the file once testing ends.